**Q: Ran the Claude Cookbook tool-search notebook, got shape (8, 384). Is that right?**

Yes, that is the expected result. In the Python recipe "Tool search with embeddings", embedding the 8-tool demo library with SentenceTransformer's all-MiniLM-L6-v2 yields a NumPy array of shape `(8, 384)`. The array has one row per tool, and each embedding has 384 dimensions.

```python
tool_embeddings = embedding_model.encode(tool_texts, convert_to_numpy=True)
print(f"✓ Created embeddings with shape: {tool_embeddings.shape}")
```

```
✓ Created embeddings with shape: (8, 384)
```

Here `embedding_model` is the loaded all-MiniLM-L6-v2 model and `tool_texts` is the list of tool definitions converted to readable text. The 8 comes from the four Weather and four Finance tools in the library, while the 384 comes from the embedding model.